**Is `mcp-client-2026-11-21` some kind of credential?**

*Sorry if this is basic! I saw that string in a colleague's Claude API request for an MCP tunnel and wondered if it's a password or a client ID I should keep secret.*

It's a beta header value, not a credential. On the Claude API, beta headers give you access to experimental features and new model capabilities before they become part of the standard API. The value travels in the `anthropic-beta` header, or in the `betas` list in the Python SDK.

MCP tunnels on Claude Platform, which let Claude call private Model Context Protocol (MCP) servers, are a research preview. Messages API requests that use them need `mcp-client-2026-11-21`, `mcp-client-2026-09-15` or `mcp-client-2025-11-20`. Authentication is separate: one accepted option is a Developer API key scoped to the tunnel's workspace.